Thinking, the Claude API feature in which Claude works through a problem before answering, helps most when the answer depends on steps. Math, coding, analysis and agent work are the typical cases. A lookup or a short label gains little from it, and Claude thinks little about requests of that kind. The benefit depends on the task and is not uniform across answers.